`implicit: true` marks an implicit membership in the response of the Claude API's beta List Workspaces For Service Account endpoint (`GET /v1/organizations/service_accounts/{service_account_id}/workspaces`). Such an entry appears when the service account has no explicit membership in the default workspace. In that case the endpoint returns the implicit membership as the first entry on the first page. In JSON the marker looks like this:

```json
{
  "implicit": true
}
```